A brewery group's developer needs half an hour to renew the TLS certificate on the server that approves employees' Claude prompts. His first idea is to shut it down and let the calls fail.

Inference hooks for Claude Enterprise have a proper pause. On the Inference hooks settings page, turning **Enforce verdicts** off stops all checks within about a minute, and nothing more goes to the AI security server, the endpoint that returns allow or deny verdicts. Requests already in flight complete under the old setting, so he should leave the server running briefly before taking it down.

The settings page remains available during the pause, and the endpoint configuration, custom headers and signing secret are kept. Nothing is inspected while the switch is off, and it doesn't come back by itself: once the server is ready, an **Owner** or **Primary owner** turns **Enforce verdicts** on again.